A demand-generation manager wants to review what viewers are asked when they sign up to watch recorded demos, and then change those questions from an internal tool. In the Zoom Events API, a Video On-Demand (VOD) channel has its own registration questions resource. The Zoom plugin, a partner-built Claude plugin in Anthropic's knowledge-work-plugins repository, lists it under the Video On-Demand Registrations tag of its Events reference:

```
GET /zoom_events/hubs/{hubId}/vod_channels/{channelId}/registration_questions   getRegistrationQuestionsForVODChannel
PUT /zoom_events/hubs/{hubId}/vod_channels/{channelId}/registration_questions   updateRegistrationQuestionsForVODchannel
```

Reading uses GET. Updating uses PUT, whereas the channel itself is updated with PATCH. The operation IDs differ in case at the end: `VODChannel` for the read and `VODchannel` for the update. The base URL for both is `https://api.zoom.us/v2`.